# How to Plan Network Access for a Claude Tag Environment

Claude Tag sessions run in a sandbox whose outbound traffic crosses Agent Proxy, the network boundary that decides which requests leave. These steps help an admin predict what a Slack channel's sessions can reach.

**1. Start from the default.** A new environment's network access level is **Limited access**. Before anything is configured, sessions can already reach a documented set of package registries and developer hosts. For a tighter starting point, pin an environment with a stricter level, for example **No access**.

**2. Count the ways in.** Each destination, apart from GitHub API requests and git operations, is checked against three allow layers: a credential's rule (its allowed websites), allowed domain entries, and the environment's network access. A request passes when any single layer permits it and no blocked domain intervenes. Hosts that no layer permits are refused.

**3. Use a domain entry for hosts that need no credential.** Agent Proxy forwards a request credential-free when the destination is an allowed domain for the channel, the method and path fit the entry, and the domain either matches no credential or takes priority over one. It does the same for a host the environment's network setting allows, as long as no domain entry limits that host.

**4. Know what method and path limits replace.** Once a domain is limited to certain methods or paths, the environment's network access stops applying to requests Agent Proxy receives for that domain. Permit just `GET` on `example.com` and `POST` is refused there, however open the environment is. A `*` entry differs: limiting its methods or paths keeps the environment's access in force.